Assistant prefill returned a 400 error on Claude Fable 5 and Claude Mythos 5 when the models launched on June 9, 2026, and so did manual extended thinking budgets. A third pattern, disabling thinking, was unsupported as well:

```
thinking: {"type": "disabled"}
```

On these two models adaptive thinking was the sole thinking mode, so a Claude API request could neither switch thinking off nor set a thinking budget by hand.